**Q: As a security reviewer, I'm uneasy that MCP clients accept an `iss` the authorization server never advertised. Doesn't that weaken things compared with discarding the response?**

SEP-2468, the Model Context Protocol (MCP) proposal created 2026-03-25, argues it does not. The issuer a client records always comes from a metadata document it has already validated per RFC 8414 §3.3, so any `iss` (issuer) value that arrives is checked against an authentic baseline. Mismatches are always rejected. The only difference from discarding is that a response whose `iss` matches the baseline gets accepted. There is a practical reason too: authorization servers often begin emitting `iss` before their metadata sets `authorization_response_iss_parameter_supported`, and discarding responses during that window would break legitimate flows without any security gain.